List operations for vaults and vault credentials in Claude Managed Agents (beta) return paginated results, ordered newest first. A vault is the collection of third-party credentials associated with one end user. Archived vaults and archived credentials do not appear in these lists by default. Passing `include_archived=true` adds the archived records to the results.